Claude Cowork users who want to group tasks in a workspace with its own memory, instructions, links, and files can do so with a feature open to every Cowork user. Team and Enterprise owners currently have no organization-level way to limit who creates these workspaces, since the feature lacks admin controls of its own. Cowork calls these workspaces projects.